**The sidebar loads but nothing finishes**

A Claude sidebar that appears in Google Docs, Sheets, or Slides but never completes its actions is the known behavior in Firefox. Switch to Chrome, Edge, or Safari, the browsers that the Claude for Google Workspace beta supports. Two other things people look for are absent as well. You cannot dictate by voice in the sidebar, and passing a task among Excel, Word, and PowerPoint (called "Work across apps") belongs to Microsoft 365.